**Q: I assumed Claude Desktop usage tracking runs automatically for every organization. Why do we have no numbers?**

It doesn't run automatically. In a Claude Desktop third-party (Desktop 3P) deployment, usage analytics in the Enterprise Admin Console is off by default, and an Owner or Primary Owner has to turn it on. Once on, it counts sessions and tokens in two tabs of the app: the Claude tab and the Code tab.

Two kinds of organizations can't enable it at all: those that are HIPAA-ready and those that have customer-managed encryption keys. If either applies to your organization, usage analytics isn't available to you.